Before relying on the server to retry refusals, check both the model and the platform. The model must be one of `claude-mythos-5-2`, `claude-mythos-5-1`, `claude-fable-5-2`, `claude-fable-5-1`, `claude-fable-5`, `claude-sonnet-5-6`, `claude-sonnet-5-5`, `claude-opus-5-6`, `claude-opus-5-5` or `claude-opus-5`. The platform must be Claude Models on Google Cloud (Anthropic managed) or the Claude API. Those combinations support server-side fallback, which has beta status on each of the two platforms.